Reaching Claude through a cloud platform from Java takes two artifacts. The base `anthropic-java` dependency of the Anthropic Java SDK stays in the build and provides `AnthropicOkHttpClient`, while an add-on for the chosen platform sits beside it with a matching version number. For Amazon Bedrock in Gradle:

```kotlin
implementation("com.anthropic:anthropic-java:3.27.0")
implementation("com.anthropic:anthropic-java-bedrock:3.27.0")
```

The add-on supplies a platform-specific `Backend` implementation, and the client builder receives it through the `.backend()` method:

```java
AnthropicClient client = AnthropicOkHttpClient.builder()
    .backend(BedrockMantleBackend.fromEnv())
    .build();
```